An empty line from the lookup below, during a Kubernetes rollback of self-hosted Claude Managed Agents, means that you should verify which cluster `kubectl` is pointed at. When the lookup works, it prints the name of the server's Deployment, which later rollback commands need:

```bash
server=$(kubectl -n cma-server get deployment -l anthropic.com/role=server -o jsonpath='{.items[*].metadata.name}')
echo "$server"
```

Those commands read the name from the variable `$server`.